`max_retries` is the Anthropic SDK setting that customizes automatic retries for Claude API calls. The SDKs already retry 429 (rate limit) and 5xx errors on their own, using exponential backoff, and the default is `max_retries=2`. An application with different retry needs changes this value. One 429 does not benefit from retrying: when the monthly spend cap is reached, retries fail until access resumes.